**Going back to an earlier point in a conversation**

Thirty messages into plotting a mystery novel with Claude, Odette decides the story went wrong around message ten. She would like to split off a second version of the conversation from that spot and try a different culprit while keeping the first version.

That action is called branching, and branching a conversation from an earlier point isn't available in the unified Claude experience, where chat and Claude Cowork share a single conversation. The limit applies wherever the unified experience runs: Pro, Max, and Ultra plans on web, desktop, and mobile, and Team and Enterprise plans with **Chat and Cowork unified** turned on.

Odette can start a new conversation and describe the plot up to that point. During a longer task, she can also stop or redirect Claude while it works.